"Surface looks wrong" is all a finishing operator could say about a rejected part, and no gage reading was taken. The technician assigned to investigate wants to know how far an analysis can go on that. The NCR contract in the claude-for-manufacturing plugin (repository anthropics/claude-plugins-official) covers two related cases for `root-cause-capa`, the skill that consumes a nonconformance report (NCR). In both, the skill degrades rather than blocks.

When `is_subjective` is true, meaning the finding was captured as observed and flagged as an opinion, the skill skips computed pattern checks that need a measured characteristic and says why. It cannot run such a check against a subjective finding and needs to know that before trying. When the `measurements` list is empty, it reasons from the condition as described, and no SPC (statistical process control) drift check is possible.